CNC toolpath checks for a machine-shop quoting tool execute on the company's own servers, while Claude Managed Agents runs the agent. The developer wants to adopt async tools and asks whether the company-run execution environment must go.

It can stay. Self-hosted sandboxes are supported in sessions with async tools, on one condition: update the sandbox worker first, and only then start using async tools.

The rest of the setup can also carry over. Permission policies, session budgets, subagents, advisors, workflow runs, defined outcomes, MCP servers, web fetch, scheduled deployments and OpenTelemetry spans all work with async tools, each with its own rules. For example, a script has no OpenTelemetry span. Session webhooks are supported too, although a call might get no webhook. All of this is beta, under the header `managed-agents-2026-04-01`.